**Fixing a bad Project ID reported at Claude Code startup**

A wrong claude.ai Project value for usage reports shows up in two ways when an interactive Claude Code session starts. If Claude Code rejected one value and used the next source, the line includes `ignored the invalid`, and the value it points to should be corrected. If the value isn't a Project UUID or ID, the line can begin with `No claude.ai Project for usage reports`. In that case, recopy the text between `/project/` and any question mark in the Project's address, or, when told to ask an administrator, have them correct the managed settings value or organization default.